An analyst at a payments company wants to see only small transfers sent to a handful of known addresses during one quarter. The TRES Finance GraphQL `subTransaction` query can narrow results that way, and the tres-rollup-rules skill in the TRES Finance plugin for Claude Code gives the exact filter names, marked as verified. Amounts are bounded with `amount_Gte` and `amount_Lte`, and fiat values with `fiatValue_Gte` and `fiatValue_Lte`. Dates use `timestamp_Gte` and `timestamp_Lte`. Counterparties are matched with `sender_Identifier_In: [String]` and `recipient_Identifier_In: [String]`, both arrays. A single method is selected with `tx_MethodId: String`; to see all methods at once, the query can group by `tx__method_id` instead. The analyst's question combines an upper amount bound, the recipient list and the two timestamps.